`inference.gateway.url`, when `format` is `bedrock-invoke`, holds the model route of the gateway that a self-hosted Claude Managed Agents server calls. That format is for a model gateway that accepts Amazon Bedrock's InvokeModel requests. The placeholder `{model}` marks where the model ID goes. The URL must be `https://` and must end in `/invoke`. The gateway lines of the settings file look like this:

```yaml
inference:
  provider: gateway
  gateway:
    url: "https://llm-gateway.example.com/v1/model/{model}/invoke"
    format: bedrock-invoke
```